**Q: What sensitive material sits inside the mcpdod process while my connections are open?**

For as long as it runs, `mcpdod`, the background daemon of the MCP Inspector v2 mcpdo tool, keeps several things in memory for every open connection. It holds the live MCP connection itself, and for a stdio server also the child process, which is started with the daemon as its parent. It holds the connection's resolved configuration, which includes stdio `env:` values pulled from the secret store. For HTTP connections, it holds the OAuth tokens in use. The daemon also re-reads those tokens from the store when it needs to re-dial a transport that has dropped.